**Q: We don't save our assessments or vendor reviews in any one folder yet. That makes `/policy-monitor` useless for us, doesn't it?**

Not entirely. In Anthropic's ai-governance-legal plugin, `/policy-monitor` crawls the folder holding completed AIAs (AI impact assessments), triage results and vendor AI reviews to detect when your practice has drifted ahead of your written AI policy. If outputs aren't saved anywhere yet, the skill still works in direct-query mode, where you ask something like "we want to start doing X, does our AI policy cover it?" What you lose is the crawl sweep, which has nothing to scan until you start saving outputs.